Bash commands in Claude Desktop's Code sessions on Windows changed in v18.57950.2 (2026-12-09): they began to keep double backslashes exactly as written. A `\\` in a command therefore stayed as two backslashes. The release advised people to check any saved commands and skills in which they had doubled backslashes. The change was listed for Windows.